The escalation matrix in the ai-governance-legal plugin, part of Anthropic's claude-for-legal repository, records who receives matters that need more senior sign-off. It comes from the user's answer during the cold-start interview, the plugin's setup conversation, and it feeds every skill's routing logic. The skills /use-case-triage, /vendor-ai-review and /reg-gap-analysis all check the matrix before telling the user to hand something up. That check is how the plugin decides whether to say "you can handle this" or "loop in [X]."